**Can I leave orchestration mode on for everything in my Claude API app?**

*It's aimed at the most thorough answer, so defaulting to it seems like a free upgrade. I figure it's still one request per user message.*

It isn't free. An orchestration mode makes fanning out to parallel subagents the default for substantive tasks, and one user request can then spawn many separate subagent conversations. That fan-out multiplies your token usage. For a sense of scale, Anthropic's example allows as many as 200 subtasks to be queued in one call to its Workflow tool.

Save the mode for work that is worth the expense. When that work is finished, send the exit notice and the orchestration tool returns to per-request opt-in.